**Our pitch deck template labels a row differently from how my source documents name the same figure. Which wording does the Pitch Agent go with?**

The template's wording, once the match is confirmed. The pitch-deck skill in the Pitch Agent plugin, part of Anthropic's financial-services repository, includes a Content Mapping Reference (`slide-templates.md`) that guides how data is placed into a deck template. For terminology conflicts it sets four steps. First, identify the term the template uses and the term the source data uses. Second, confirm that both refer to the same concept. Third, use the template's terminology in the output. Fourth, add a footnote if clarification is needed. The confirmation step comes before the swap, and the same reference warns that metric definitions must match the underlying documents, naming Revenue vs. Net Revenue and EBITDA vs. Adjusted EBITDA.